**A busy Claude Tag session and the mix of token IDs it produces**

Under heavy activity, a single Claude Tag session may be using many federated agent access tokens simultaneously. Your gateway's logs will then show unfamiliar IDs appearing inside the roughly five minutes during which a token gets reused, mixed in with IDs already seen. Both patterns are normal for the `jti` claim, which holds the token's ID.